`TodoStats/inconsistent-counts` and `todos.feature/whitespace-submit` are two deliberate probe fixtures in Verifiable React, the todo sample in anthropics/cwc-workshops. Probe fixtures are render configurations that serve as adversarial edge cases. `TodoStats/inconsistent-counts` is designed to fail, which proves that the framework catches lies and does not just confirm truths. `todos.feature/whitespace-submit` drives the real form with whitespace and asserts that the count did not change, making it a behavioral probe at the feature surface.